The URL decides which stored credential goes with which MCP (Model Context Protocol) server in Claude Managed Agents. An agent declares a server with a `url` such as `https://mcp.linear.app/mcp`, a credential is tied to that single URL, and Anthropic does the matching. For a session to use the credential, the create request has to name the store that holds it, as in `{"agent": "agent_abc123", "environment_id": "env_abc123", "vault_ids": ["vlt_abc123"]}`. That store is a vault, and `vault_ids` is the field that attaches it.